Following a merger, a cloud architect supports three business units, and each has settled on a different cloud vendor's AI platform. All three want Claude Code. He needs to know whether enterprise deployment accounts for the platforms they already use before he promises anything.

Enterprise deployment of Claude Code covers three platforms: Amazon Bedrock, Vertex AI and Microsoft Foundry. He can compare each unit's platform against those names and then consult the enterprise deployment overview for Claude Code, which addresses all three. Claude Academy's AI-native SDLC playbook lists enterprise deployment among the items a platform team sets up. In the playbook's rough rollout order, it comes after managed MCP and just before enterprise network configuration, which makes network configuration the architect's next topic once deployment is planned.